**Worked example: reading an outcome-oriented session log in Claude Managed Agents**

A developer starts a Claude Managed Agents session with `user.define_outcome`, the event that begins a rubric-graded iterate loop. Below is an illustrative excerpt of event types, not a guaranteed order:

```
user.define_outcome
span.model_request_start
span.model_request_end
agent.tool_use
agent.tool_result
agent.mcp_tool_use
agent.mcp_tool_result
session.thread_created
span.outcome_evaluation_start
span.outcome_evaluation_ongoing
span.outcome_evaluation_end
```

The first line is the developer's own event, echoed back. Each remaining type begins with a namespace. `agent.` lines concern agent output and tool activity, `session.` lines concern state, updates, usage and errors, and `span.` lines concern model requests and outcome evaluation. The fourth namespace, `workflow_run.`, is absent from the excerpt.

`agent.tool_use` shows a built-in tool from `agent_toolset_20260401`, and `agent.tool_result` holds what it returned. The next pair is the MCP counterpart. On either use event, the developer can read `evaluated_permission` (`allow`, `ask` or `deny`) and will usually find `evaluation` beside it.

`session.thread_created` needs a closer look. Suppose its thread name is `anthropic.advisor` and its `workflow_run_id` is `null`. An advisor consultation has started, and no workflow run is behind it. The same event type would announce a spawned subagent thread in a multiagent session, or a thread created by a workflow run, in which case `workflow_run_id` would hold that run's id.

The last three lines are the grader's progress reports for this outcome-oriented session: evaluation began, continued and ended.